**Design note: limits that Claude Code tightened in 2.1.221 and 2.1.222**

Both releases, dated August 4, 2026, narrowed what a repository, a command or Claude itself can do.

*Repository settings.* Remote Control lets web and mobile clients attach to a Claude Code session. Version 2.1.222 stopped `.claude/settings.json` and `.claude/settings.local.json` from turning on its auto-start. The rule is one-directional: those repo-local files can still turn auto-start off, and enabling it happens at user scope through `/config`.

*Repository diff configuration.* In 2.1.222, three diff displays moved to raw git blob content: `/diff`, the Remote Control workspace diff, and file-edit diffs in Claude Code on the web sessions. Workspace-configured diff drivers and textconv no longer shaped them.

*Messages between agents.* Auto mode relies on a permission classifier. Version 2.1.222 had the classifier evaluate messages sent to other agent sessions with `SendMessage` before dispatch.

*Skills that Claude may not invoke.* When Claude tries to invoke a skill marked `disable-model-invocation`, it is refused. The 2.1.222 refusal started telling Claude to ask the user to run the skill, not to replicate the workflow itself.

*Credential files.* Version 2.1.221 added `mode: "mask"` for sandbox credential files on Linux and WSL. A sandboxed command reads a sentinel copy, a stand-in for either the whole file or only the spans an `extract` regex captures, and the sandbox proxy substitutes the real value on egress. File masking on macOS falls back to `deny`.